**Why Claude returns too much financial data, or the wrong data**

Receiving a flood of figures, or finding that a critical metric never appeared, is a risk whenever a financial request to Claude lacks precise instructions. The remedy is to be specific and clear. Identify each company by its ticker (MSFT for Microsoft, for example), give the exact name of every metric, state the time period covered, and say what format the output should take. Clear specifications of this kind save time and improve accuracy.